**Q: Does picking `auto` permissions for a Claude Managed Agents agent add any work on my side, or is it one line of PHP and done?**

Setting it takes one line, but you also owe it some handling code. In PHP SDK 1.0.0+ the policy object is built with no arguments:

```php
use Anthropic\Beta\Agents\BetaManagedAgentsAutoPolicy;

$policy = BetaManagedAgentsAutoPolicy::with();
```

Earlier SDK versions need a `type:` argument on most `::with()` calls.

The extra work exists because a tool call under `auto` can pause and wait for approval. It stays paused until the loop that streams the session's events sends an answer, so your application has to include that step. Answer `deny` when nobody is watching the run, and never write a handler that answers `allow` to every paused call.